**Troubleshooting: expected traces are missing with Claude Platform OpenTelemetry**

*Symptom.* A team has turned on OpenTelemetry tracing for Claude Platform, and the data it expected is absent or incomplete.

*First question: which form of tracing is in use?* Claude Platform offers SDK tracing and API tracing, and their coverage is not the same. Something you are looking for may fall under the coverage of the other form, so confirm this before hunting for a fault.

*If you use API tracing,* work through these checks:

- Confirm that a destination was added, through either the Console or the Admin API (the organization management API), and that the relevant workspace was selected for it.
- Inspect `state` and `delivery_health`, two fields included in responses from the telemetry destinations API. That API is in beta and operates at the organization level.
- Compare what you see with the delivery rules and limits of API tracing, and look for delivery errors.
- If the issue concerns `traceparent`, note that API tracing supports propagating it, and review how your setup uses it.

*If you use SDK tracing,* check the pieces of its setup in turn. Verify that the install command you ran was the one for your language, that a tracer provider is set up, and that the SDK options and environment variables hold the values you intended.